**Q: I handle civil disputes, not patents. I figured the Claim Chart Builder in Claude for Legal is patent-only. And does anything watch the docket for me?**

The Claim Chart Builder is not limited to patents. It builds an element-by-element claim chart for either a patent or a civil cause of action. It is part of the `litigation-legal` plugin in Anthropic's Claude for Legal and runs with:

```
/litigation-legal:claim-chart
```

For the docket, the same plugin includes the Docket Watcher, a scheduled agent that monitors court dockets for filings and deadlines. The charts and docket reports are drafts for attorney review, so a lawyer verifies them before they are relied on.